**One-time maintainer setup for publishing `@quickdesign/cli`**

Automated npm publishing of the QuickDesign CLI through GitHub Actions calls for two setup steps, done once by maintainers. First, a granular npm access token is created, scoped to `@quickdesign`, with read+write access and bypass-2FA. Second, that token is stored in the GitHub repository as a secret (Settings → Secrets and variables → Actions), under the name `NPM_TOKEN`.